Which course, what state, and when? A developer at a sports-equipment maker needs those answers to lay out a "learning history" card in the employee mobile app, and wants to know what a Claude Academy record contains.

The Admin API's enrollments endpoint returns one enrollment per member per course. These fields cover the card:

```json
{
  "course_id": "acco_tk9do23ky8ac",
  "course_title": "Claude Code 101",
  "status": {
    "type": "completed",
    "completed_at": "2026-10-08T18:04:00Z"
  },
  "created_at": "2026-10-03T16:20:00Z",
  "updated_at": "2026-10-08T18:04:10.250000Z",
  "badge_issued_at": "2026-10-08T18:04:10Z"
}
```

`course_id` and `course_title` name the course. `status` is an object, and for a finished course its `type` is `completed` with the time nested inside as `completed_at`. The three timestamps `created_at`, `updated_at` and `badge_issued_at` sit at the top level of the enrollment. Reading them takes an Enterprise Admin API key with the `read:academy` scope, and the endpoint is open only to Claude Enterprise organizations without HIPAA readiness enabled.